A construction group runs its models through Microsoft Foundry, and its site managers and estimators have Entra ID accounts. Siobhan, the systems administrator, wants them to reach the models from Claude Desktop without her passing a key around.

The Enterprise Admin Console fits: Anthropic hosts the Claude Desktop 3P configuration, and the app sends model requests to the chosen inference provider. With the Owner or Primary Owner role, Siobhan signs in at claude.ai, switches to the organization, and opens **Organization settings > Desktop 3P > Connection**. She selects Microsoft Foundry and sets **Credential kind** to **Interactive sign-in**, the recommended kind for this provider. She fills in **Entra ID tenant ID** and **Entra ID client ID**, while **Entra ID sign-in flow** is optional. Then she clicks **Save changes**.

This provider sign-in is separate from each user's Claude sign-in.